**I'm writing tickets for a Claude computer use project. How should I split up the infrastructure?** *I manage the team and don't want to miss a piece.*

Plan one ticket per component of the sandboxed computing environment, the isolated place that computer use requires so Claude can work safely with applications and the web. There are five:

1. A virtual display that renders the desktop Claude sees in screenshots.
2. A desktop environment, meaning a lightweight Linux UI.
3. Preinstalled applications for Claude to complete tasks with.
4. Tool implementations, the code that turns Claude's requests into real operations.
5. An agent loop program that carries actions to the environment and results back to Claude.

Your team provides this environment, since the `computer_toolset_20260801` toolset is a client toolset whose calls run in an environment you control.